**What makes interactive and personalized systems possible with Claude**

Building an interactive system or a personalized experience on Claude draws on two capabilities. One lets the system respond to what people ask, and the other examines text, which includes understanding sentiment and preferences. A reference answer in the evaluation set of the Claude Cookbook's RAG (retrieval augmented generation) guide, dated July 2, 2024, with a recorded run on Claude 3 Haiku and Claude 3.5 Sonnet, names them as question answering and text analysis.